Resumable Messages are an exception to the simple retry loop for Claude refusals. That loop sends the same request to each model in order until one returns something other than `stop_reason: "refusal"`. A refused request that turns Resumable Messages on does not use it. For such a request, follow the separate Claude Platform procedure called "Refusals and fallback with Resumable Messages" instead.